Every month, a finance analyst named Dana asks the engineering team how much each claude.ai Project cost, and an engineer splits the totals by hand in a spreadsheet. The engineer's reporting script is written in Ruby.

Anthropic Ruby SDK 2.20.0, released on 2026-12-10, covered this need. It added claude.ai Project filtering and grouping to the usage and cost reports, so the script can narrow a report by Project or group it by Project. It also added Project tag filtering and grouping to the same reports, and support for Project tags in the Admin API, which suits Dana's wish to see tagged Projects together.

The same release added `delivery_health.traces` to beta telemetry destinations. The engineer needs version 2.20.0 or later of the SDK to use these additions.